**Q: Which keys set the region and a private endpoint for Claude Desktop on Vertex?**

For Claude Desktop on 3P (third-party inference) with Google Cloud's Agent Platform, formerly Vertex AI, two string keys cover this. Both have been available since version 1.2581.0.

- `inferenceVertexRegion` is the GCP region where your Vertex AI Claude models are deployed. It can be a single region such as `us-east5`, the `eu` or `us` multi-region, or `global`.
- `inferenceVertexBaseUrl` is your Private Service Connect endpoint, if you use one. It is optional, so leave it out otherwise.

In the in-app configuration window, these keys appear as **GCP region** and **Vertex AI base URL**. A base URL delivered by a bootstrap server is subject to extra user-approval and origin rules.